Ravi left Claude working on code on his own laptop, closed the lid, and checked from his phone an hour later. The task shows "Lost contact with your folder".

In Claude Code Projects (public beta), a thread is a session Claude runs for one task, and it can run on your computer through Remote Control, which connects claude.ai to a local Claude Code session. This message means that session stopped responding, usually because the computer slept or the desktop app or `claude remote-control` quit.

Ravi wakes the laptop first. If the desktop app has quit, he reopens it and checks that the Remote Control dropdown still reads **Continue and start new sessions** or **Only start new sessions**. If he connected from a terminal and the command has quit, he runs it again in the same folder:

```
claude remote-control
```